Cache hits in a long tool loop depend on earlier messages staying unchanged between requests. An application that wants a fresh reminder every round can satisfy that on the Claude Messages API by only appending: new reminders go at the end, and old ones are resent as they were. The old ones send no text to the model once a user message follows them, and the prompt cache continues to match. The mechanism is the turn-scoped system message (`role: "system"`, `clear_at: "next_user_message"`), in beta with the `mid-conversation-system-clear-at-2026-08-21` header.